Some related topics have missing pages, while others are worth ignoring, and telling the two apart is a step in keyword research. Automations.app's Keyword Research Skills plugin for Claude addresses that step by drawing on competitor rankings and first-party coverage to find credible gaps. According to the Claude marketplace listing, the skill for this job is `content-gap-analysis`.